**If I write the first few tags of Claude's reply myself, won't it just output them again at the top of its response?**

No. With prefilling, where you supply the start of the `Assistant` turn, Claude picks up at the point where your text stops and does not restate it. This holds for models that support prefilling, which excludes Claude 4.6 and later models and Claude Mythos Preview. Take a sales report with this prefill:

```xml
<report>
    <summary>
        <metric name=
```

Claude's output then begins partway through the tag:

```xml
"total_revenue">$842,567.00</metric>
```

The generated text starts with the attribute value and lacks the opening `<report>` and `<summary>` tags. The complete XML document is your prefill followed by Claude's continuation.